`output_config.effort`, set per message (a beta capability of the Claude API), adjusts the effort level during a conversation, but on Claude Sonnet 5.5 it cannot move the level while `thinking: {"type": "between_tools"}` is in use. Under that thinking type, which omits up-front thinking, a per-message value that differs from the level already in effect gets a 400 error. A conversation that needs different effort on different turns has to run with adaptive thinking.